**Q: I use a model in Claude Code every day, but it isn't in the Claude Tag model picker. Bug?**

Probably not. The Claude Tag picker shows the models your organization allows for Claude Code, leaving out any that Claude Tag doesn't support. It can therefore be missing models you see in Claude Code itself.

The Model setting decides which model new sessions in a scope start on, a scope being a channel, a workspace, or the whole organization. Set it for the organization in the Model row on the main Claude Tag page at `claude.ai/admin-settings/claude-tag`, or on an individual workspace's or channel's page. A channel's choice overrides its workspace's.